**One batch result handler, two Python versions**

A team runs Python 3.12 on laptops and Python 3.9 on an older server, and both read output from Claude's Message Batches API with the Anthropic Python SDK. The handler branches on `result.result.type`, the outcome of each batched request. The laptop version uses `match/case`, which exists only in Python 3.10+:

```python
for result in client.messages.batches.results(message_batch.id):
    match result.result.type:
        case "succeeded":
            msg = result.result.message
            text = next((b.text for b in msg.content if b.type == "text"), "")
            print(result.custom_id, text[:100])
        case "errored":
            print(result.custom_id, result.result.error.error.type)
```

The server needs an `if/elif` chain with the same logic:

```python
for result in client.messages.batches.results(message_batch.id):
    outcome = result.result
    if outcome.type == "succeeded":
        text = next((b.text for b in outcome.message.content if b.type == "text"), "")
        print(result.custom_id, text[:100])
    elif outcome.type == "errored":
        print(result.custom_id, outcome.error.error.type)
```

Only the syntax differs, and the paths into the result object are identical. On success the message is at `result.result.message`. The `next(...)` expression walks through its `content`, picks the first block whose `type` is `"text"`, and falls back to an empty string when there is none.

On failure the API error is at `result.result.error.error`, and the repeated attribute name is intentional. A `type` of `"invalid_request_error"` marks a validation error, so the request has to be corrected before another attempt. Any other `type` is a server error, which is safe to retry.

Both excerpts omit two outcomes for brevity. A complete handler also has branches for `"canceled"` and `"expired"`.